Two or more connected platforms allow cross-source validation, so brand discovery in the Brand Voice plugin for Claude Cowork works best with 2+ platforms. A user who has connected just one should expect lower confidence scores on the results. Claude is instructed to raise this as a warning during platform validation, under the rules of the `/brand-voice:discover-brand` command.